**I'm tuning `keep` for tool result clearing. Do my async calls use up slots in that count?**

Not the ones you answered with `status: "running"`. With async tools on the Claude API you can reply to a tool call with that status, and the `clear_tool_uses_20250919` strategy then leaves the call out of its counting. It does not count toward `keep`, and it does not count toward a `trigger` expressed in `tool_uses` either.

So when you pick those values, base them on the calls that were not answered as running. The excluded calls still occupy space: the strategy never clears them or their results, and their tokens remain in the prompt. This applies to context editing, which is in beta under the header `context-management-2025-06-27`.